Person-months of work, summed across engineering, design and any other function involved, form the denominator of one scoring formula in the roadmap-update skill of the Product Management plugin (anthropics/knowledge-work-plugins). The numerator multiplies three factors: Reach, Impact and Confidence. The first of these is a concrete count of users or customers affected over a given period, for example "500 users per quarter". Dividing the product by Effort gives (Reach x Impact x Confidence) / Effort, which is the RICE score for the initiative.